A REVIEW.md file placed in a folder above a committed change is now followed when that change is reviewed locally, starting with Claude Code 2.1.334. Two conditions come with the behavior: the review is a local one, and the change is committed. Anthropic's changelog calls the feature folder-level REVIEW.md support, and it was added to the `/code-review` command.